**Q: I only plan to use the Anthropic SDK from my own machine, no cURL at all. Can I skip installing Google's command-line tool?**

Install it anyway. The gcloud CLI is a prerequisite for local development against Claude Models on Google Cloud (Google managed), and the SDK route uses it too. The SDK client authenticates with Application Default Credentials, and to set those up you might need to run a gcloud command:

```bash
gcloud auth application-default login
```

Should you later try cURL from the same machine, gcloud also supplies a token through `gcloud auth print-access-token`, once you have run `gcloud auth login` or `gcloud init`. The installer is at https://cloud.google.com/sdk/docs/install.